An observability engineer, Jun, wants to match what he sees in his terminal with entries in his telemetry dashboard. He needs an identifier for the request Claude Code is working on right now.

The status line JSON, which Claude Code sends on stdin to the script behind its bottom bar, includes `prompt_id`. It is a UUID identifying the user prompt currently being processed, for example `"550e8400-e29b-41d4-a716-446655440000"`, and it matches the `prompt.id` attribute on OpenTelemetry events.

When Jun first launches a session, the field isn't there. `prompt_id` appears only after the first user input, so until he has sent something the key is left out of the JSON. His script allows for that with a placeholder:

```bash
jq -r '.prompt_id // "no prompt yet"'
```